An instructor is building a quiz app that drills bootcamp students on Claude Platform features. One question set covers the technique for making a repeated long prompt cheaper, and the answer key has an empty cell under "HIPAA status."

The technique is prompt caching, which lets the API resume from a stored prompt prefix and is enabled on the Messages API with `cache_control`. The correct entry is Eligible: prompt caching is eligible for HIPAA readiness, and the applicable endpoint is `/v1/messages`. The key should name that endpoint alongside the status.

Zero data retention (ZDR) is a separate item and deserves its own question. Prompt caching is Eligible there as well, with the qualifier that restrictions apply to Covered Models. That qualifier is attached to the ZDR status, while the HIPAA status reads simply Eligible.